**Q: I used the Claude Science desktop app for months. A colleague asked me where to download it, and now I'm not sure what to tell her. Is it still a separate app?**

No. The standalone Claude Science desktop app has closed, so there is no separate app for your colleague to start with. Claude Science has moved into Claude, where it is something you turn on.

Because you used the old app, you have one more thing you can do: bring your earlier work over. Go to claude.ai/move-claude-science to add your work to Claude. A migration FAQ is also available for people coming from the standalone app.